Dispatchers at a moving company add and withdraw inventory sheets while a Claude agent prepares a quote, sometimes from two offices at once. The app keeps its own tally of what has been handed over, and nobody trusts the tally anymore.

The platform can be asked directly. In Claude Managed Agents, files attached to a session (the agent's run for that quote) are its resources, and `client.Beta.Sessions.Resources.List` in the Anthropic Go SDK reports them. It takes three arguments: a context, the session ID, and an empty `anthropic.BetaSessionResourceListParams{}`. The result's `Data` field holds one entry per resource, each with an `ID` and a `Type`.

```go
listed, err := client.Beta.Sessions.Resources.List(ctx, session.ID, anthropic.BetaSessionResourceListParams{})
if err != nil {
    panic(err)
}
for _, entry := range listed.Data {
    fmt.Println(entry.ID, entry.Type)
}
```